**Q: A teammate claims Sonnet only saves money on the prompt and that generated text costs about the same as Opus. True?**

No. `claude-sonnet-5-6` is half the price of `claude-opus-5-6` in both directions on the Claude API. Input is $2.00 per 1M tokens against $4.00, and output is $10.00 per 1M tokens against $20.00. The same token counts therefore cost half as much on Sonnet, whether a request is mostly prompt or mostly response.

Sonnet is the suggested model for high-volume production work, such as summarizing documents, while Opus remains the default for most tasks. In the Python SDK you choose it through the `model` argument:

```python
response = client.messages.create(
    model="claude-sonnet-5-6",
    max_tokens=16000,
    messages=[{"role": "user", "content": "Summarize this document"}]
)
```